Field reps for a beverage brand photograph supermarket shelves, and the pictures land in a media library where each has its own link. The brand's developer is building an agent with Claude Managed Agents on Amazon Bedrock to review the displays and write follow-up notes. The plan is to hand the agent those links and let the platform retrieve the pictures.

On Amazon Bedrock, Managed Agents supports vision (image input) for all models, but it accepts base64 sources only. A base64 source carries the encoded image data itself, unlike a `url` source that points to a hosted image or a `file_id` returned by the Files API. The application has to download each shelf photo from the library, encode it as base64, and send the encoded data to the agent. The choice of model does not lift the restriction.